A deadline such as "We need to ship in 2 weeks" or a load target such as "Must handle 10K rps" shapes the answer to an architecture question, so users are advised to state it at the start of a request. That advice comes from the tips of the `/architecture` skill, the Engineering plugin's tool for Architecture Decision Records (ADRs) and design evaluation, published by Anthropic in the anthropics/knowledge-work-plugins GitHub repository.